**Q: Who do I even ask about getting Claude Opus 5.6 with zero data retention? We have the legacy arrangement.**

You do need to ask, since Legacy ZDR (legacy zero data retention) doesn't extend to Claude Opus 5.6 for every organization that has it. Opus 5.6 is a Covered Model, which means 30-day retention unless you qualify for zero retention.

Go to your account team to confirm eligibility if you run a platform offering Claude to your own customers, use Claude through a cloud provider, or simply have an Anthropic account team. On Amazon Bedrock, AWS can confirm it too. With no account team, apply in the Verification Portal, unless you already qualify for Enterprise Frontier Safeguards. Not every applicant is approved, and some uses also require accepting the Platform Zero Data Retention terms.